The `default` model setting in Claude Code picks a model from your account type. For Pro, Max, Ultra, Team, and Anthropic API accounts it gives Opus 5.6. On Enterprise it gives Opus 5.6 when the organization allows that model, and otherwise Opus 5.5 or another allowed model. One exception applies on the Anthropic API, subscription plans included: with fast mode on, a new session that would default to Opus 5.6 can start on Opus 5.5.